The Platform Zero Data Retention terms are what a company accepts in order to offer zero data retention (ZDR) to its end customers in promptable offerings on certain Claude models. They aren't a prerequisite for user profiles. Without accepting them, you can still create user profiles, and you can still send user profile IDs on requests. Having a profile doesn't make an end customer eligible for ZDR.